An inside sales manager wants his callers to have fresh numbers tomorrow and his records brought up to date, with no emails going out. The contact-actions skill in the Common Room plugin for Claude offers two actions that send no messages. `add_to_call_list` adds contacts to a dialer call list. `export_to_crm` creates or updates records in the CRM. The export carries a caution, since it overwrites fields on existing records. The same `export_to_crm` action also serves a third goal: adding people to Outreach as prospects without placing them in a sequence, which likewise sends nothing. For his callers Claude would use the call list action, and for the record refresh it would use the export, with the overwrite stated in the approval before the run.